**Q: Our dependency list has Anthropic's PHP SDK down as MIT. Is that still accurate?**

Only for older material. The Anthropic SDK for PHP (`anthropic-ai/sdk`) is licensed under the Apache License, Version 2.0. The project changed to that license from the MIT License, and two things were not moved over. Versions released before the change remain under the MIT License, and so do third-party contributions that were merged before the change.

Your entry is therefore correct if you use a version released before the switch. For a version released after it, list Apache 2.0, and note that third-party contributions merged before the change are still MIT-licensed.